`Anthropic\Lib\Streaming` is the namespace of `MessageAccumulator`, the helper in the Anthropic PHP SDK that assembles a streamed Claude API response into one complete message. The non-beta classes for stream events and deltas, for example `RawContentBlockDeltaEvent` and `TextDelta`, are kept elsewhere, in `Anthropic\Messages`. A file that uses all three imports from both places:

```php
use Anthropic\Lib\Streaming\MessageAccumulator;
use Anthropic\Messages\RawContentBlockDeltaEvent;
use Anthropic\Messages\TextDelta;
```